**Got a minimal `httpx` snippet for revoking a user's Claude sign-in?**

This Python code unlinks a sign-in connection, the lasting link between your app and a user's Claude account:

```python
import os
from pathlib import Path

import httpx

assertion_file = Path(os.environ["CLIENT_ASSERTION_FILE"])

response = httpx.post(
    "https://auth.claude.com/v1/oauth/revoke",
    json={
        "token": os.environ["USER_REFRESH_TOKEN"],
        "client_id": "clid_01ABcDeFgHiJkLmNoPqRsTuV",
        "client_assertion_type": "urn:ietf:params:oauth:client-assertion-type:jwt-bearer",
        "client_assertion": assertion_file.read_text().strip(),
    },
    timeout=10,
)
print(response.json()["revoked_connection_ids"])
```

Set `token` to the user's newest refresh token. The request must also carry your client ID and client authentication, here a client assertion read from a file. `revoked_connection_ids` lists the connection that ended, and an empty list means nothing was unlinked. Check `response.is_success` before reading the result. An unlink can't be undone, and signing in with Claude is a Beta Service whose endpoints and parameters can change.